`ZoomS2SAuth` is a token manager class that the Zoom plugin's authentication-flows guide provides in both Node.js and Python for Server-to-Server OAuth. Its constructor takes the account ID, client ID and client secret. It caches the access token, computes the expiry from the response's `expires_in` field, and reuses the cached token until 60 seconds before expiry. After that point it requests a new token automatically. The Node.js version checks and sets the expiry in milliseconds:

```javascript
if (this.token && Date.now() < this.tokenExpiry - 60000) {
  return this.token;
}
```

```javascript
this.tokenExpiry = Date.now() + (data.expires_in * 1000);
```